**Q: I run a small contracting shop and I'm trying to picture what the Small Business plugin would actually flag for me. "Owner decision," "money moving" and "unhappy customer" sound broad. What counts?**

The triage rules for the inbox-manager skill in Anthropic's Small Business plugin attach examples to each of those signals for "Needs you," the bucket of mail the owner must act on personally. A decision only the owner can make means something like approving a change order, or accepting or declining a job. Money moving covers an invoice over the owner's threshold, a refund request or a payment dispute. For an unhappy customer, the examples are a complaint, an escalation, or a second email written in a sharper tone.